A backend engineer at a logistics company reads release notes regularly, but she learns faster by trying things herself and asking the people who built them. She wonders whether Anthropic runs anything where she could do both in a single day.

Anthropic hosts Code with Claude, a series of developer events. Each event is one day long and combines three things: hands-on workshops, live demos of new capabilities, and conversations with the teams behind Claude. The workshops match her wish to try things, the demos show what is new, and the conversations put her in contact with the people who work on Claude. Anthropic offered two ways to take part in Code with Claude: watching live from anywhere, or applying for an in-person seat in San Francisco, London, or Tokyo.